Claude Cowork needs somewhere to read pipeline data and somewhere to save its results. One local folder serves both purposes. A rep might gather `pipeline-export-W17.xlsx`, `review-doc-W16.docx` and `stage-exit-criteria.pdf` (the current export, the previous review and the stage definitions) in `Pipeline / 2026-W17` and point Cowork there. The scored sheet and new review doc are then written into that location, which is known as the working folder.